When an MCP tunnel on Claude Platform (research preview) needs its tunnel token rotated, run `setup init` again with a change-detection string that differs from the previous one. A deployment based on the Compose example or the Helm chart begins with `1`, so `2` counts as new. The flag carrying this string is `--token-version`, which has no default value of its own.

```bash
docker compose run --rm setup init \
  --api-url <claude-api-base-url> \
  --output dir:/path \
  --token-version 2
```